Deployment type determines the home of the SMTP settings on self-hosted Claude Managed Agents. With the mock sign-in provider from the quickstart, edit `compose.config.oidc.yaml`. On Kubernetes, nest the settings in the block you already have, because a duplicate block name makes Helm drop the earlier block without reporting anything. The right spot there is `config`, inside the existing `server` block.